**I've opened Claude's Connectors directory, but I'm new to this. How do I find the app I want, and what are the little labels on each listing?**

If you see **Discover** in the Connectors directory, select it first. Then you have two ways to look: enter the name of the service in the search box, or browse through the categories. Selecting a connector opens its page, where you start the connection.

As for the labels, every listing carries one of two: Verified or Community. The directory holds connectors offered by Anthropic and by other providers, each one linking Claude to an outside app or service such as a calendar, documents or an issue tracker.